Priya, a data engineer, installs a plugin from her team's `acme` marketplace in Claude Code. The listing calls it `sql-tools`, yet its skills appear under the prefix `dbkit`. She wants it switched on in a settings file and can't tell which name to type.

A Claude Code marketplace plugin has two names, and they can differ. The entry name in the marketplace's `marketplace.json` is the install and enable key. It is what goes in `enabledPlugins`, what the cache directory is named after, and what `claude plugin list` shows. The `name` in the plugin's manifest does a different job: the plugin's components are namespaced under it, and Claude Code compares it when checking for name conflicts.

Priya needs the entry name, `sql-tools`, followed by the marketplace:

```json
{
  "enabledPlugins": {
    "sql-tools@acme": true
  }
}
```